**Tempting shortcuts for a slow sandbox pod**

A sandbox pod that is slow to go away invites shortcuts, and on self-hosted Claude Managed Agents with Kubernetes they don't deliver. Deleting a `Terminating` pod a second time may not speed anything up. Reading `deleted` in the `kubectl` output is premature, because the old pod can still be running until the command gives the prompt back. The shortcut to avoid outright is `--force`, which conceals the pod without stopping its code.